A university media coordinator keeps recorded lectures in Zoom Events for students to watch whenever they like. She wants her department's web page to show which collections exist, what each one is about and which videos it holds, without changing any of them.

Zoom calls these collections VOD channels, short for video on demand. The Zoom plugin for Claude, found in Anthropic's anthropics/knowledge-work-plugins repository, carries a reference of Zoom's classic OAuth scopes, the named permissions behind each API. It lists `zoom_events_vod_channels:read` and `zoom_events_vod_channels:read:admin`, both described as "View on-demand video channels". Either one is associated with three APIs: List channels, Get VOD channel details and List VOD channel videos. Those three match her page's needs in order: the collection index, the description of a single channel and the videos inside it.